**Troubleshooting: an agent is missing from `GET /v1/agents`**

*Symptom:* An agent that you created with the Claude API's Managed Agents beta does not show up when you call List Agents.

*Cause 1: the agent is archived.* List Agents omits archived agents unless told otherwise. The optional boolean `include_archived` is false by default, so add `include_archived=true`.

*Cause 2: the agent is on a later page.* A request without `limit` returns at most 20 agents. Exactly 20 results together with a non-null `next_page` means that you have seen only part of the list. The largest allowed `limit` is 100. Beyond that, send the `next_page` cursor from the last response as the `page` parameter, and repeat until the cursor is null.

*Cause 3: a date filter excludes it.* Two optional date-time parameters narrow the list by creation time. `created_at[gte]` keeps agents created at or after the given moment, and `created_at[lte]` keeps those created at or before it. Both bounds are inclusive, so an agent created at exactly the boundary time is returned. Confirm that the lower bound is in `gte` and the upper bound in `lte`.

*Check:* This request covers March 2026, includes archived agents and uses the largest page size.

```bash
curl -G https://api.anthropic.com/v1/agents \
    --data-urlencode 'created_at[gte]=2026-03-01T00:00:00Z' \
    --data-urlencode 'created_at[lte]=2026-03-31T23:59:59Z' \
    --data-urlencode 'include_archived=true' \
    --data-urlencode 'limit=100' \
    -H 'anthropic-version: 2026-10-21' \
    -H 'anthropic-beta: managed-agents-2026-04-01' \
    -H "Authorization: Bearer $ANTHROPIC_API_KEY"
```

If the agent is still absent and `next_page` is null, remove both date filters, run the request again and follow any cursor that it returns.